**Weird one: plain text prompts stopped being checked right after the design team uploaded a batch of huge files. Connected?**

Quite possibly. In Claude Enterprise Inference hooks, file checks (beta) share a circuit breaker with prompt and tool call checks, and sustained failures of your AI security server trip it. If **Send file content** is on and your server refuses large request bodies with HTTP `413`, each refusal is a failure, so repeated big uploads can cause a trip. Prompts and files alike then fail or go uninspected, according to your **Failure handling** setting.

The fix is to make the server accept the full request size. When that isn't possible, reduce **Largest file size (MB)** until the file frames sent to your server stay under what it accepts.